# Glossary: The Moving Parts of OpenTelemetry Tracing for the Anthropic TypeScript SDK

**Span.** One timed unit of work in an OpenTelemetry trace. Traced calls through `@anthropic-ai/sdk` produce SDK spans.

**Tracer provider.** The object that supplies tracers and holds the span processors. You build it with `new TracerProvider({...})` from `@opentelemetry/sdk-trace` and make it global with `trace.setGlobalTracerProvider(provider)`. Timing matters: registration must happen before the first SDK call that should be traced.

**Span processor and exporter.** The pair that delivers spans to a destination. For console output, the `spanProcessors` array holds a `SimpleSpanProcessor`, which receives a `ConsoleSpanExporter` through the `exporter` property of an options object.

**Context manager.** The component that tracks which span is active. Registering `AsyncLocalStorageContextManager` from `@opentelemetry/context-async-hooks` is what allows SDK spans to sit beneath your application's spans.

**Propagator.** The component that writes trace context into outgoing headers. The SDK sends `traceparent` and `baggage` with whichever propagator was registered globally. A `TracerProvider` registers none, so this step is yours.

**Global registration.** One of three setter calls on objects exported by `@opentelemetry/api`. A full setup uses all three:

```typescript
const provider = new TracerProvider({
  spanProcessors: [new SimpleSpanProcessor({ exporter: new ConsoleSpanExporter() })],
});

trace.setGlobalTracerProvider(provider);
context.setGlobalContextManager(new AsyncLocalStorageContextManager());
propagation.setGlobalPropagator(
  new CompositePropagator({
    propagators: [new W3CTraceContextPropagator(), new W3CBaggagePropagator()],
  }),
);
```

**Composite propagator.** A propagator that combines others listed in its `propagators` array. In the code above it joins the W3C trace context propagator and the W3C baggage propagator.